Write down which `ant` CLI profile is active before you administer a Claude organization from the terminal. An asterisk in the output of `ant profile list` identifies it. You need it later because the admin sign-in replaces the active profile in all your shells, where clients using that profile can act with admin rights until it is switched back. The command responsible is `ant auth login --profile admin --admin`, whose `--admin` flag adds the organization-wide `org:admin` scope to the usual single-workspace sign-in.